**I've used artifacts in Claude for a long time. How are the in-line charts and diagrams any different?**

They serve different purposes, according to Anthropic's March 12, 2026 announcement. Artifacts are permanent tools and documents that Claude creates, designed to be shared or downloaded as more polished work. In-line charts, diagrams and visualizations, which Anthropic released in beta in Claude's chat conversations, are built by Claude to aid your understanding while it discusses the topic at hand. An artifact is therefore something meant to be kept or passed along, while an in-line visual supports the explanation that Claude is giving at that point in the conversation.